**Q: I opened Connect storage but can't pick Google Cloud Storage. Should I go ahead with the org policy work and sort that out later?**

Contact your Anthropic account team first. On Claude Platform, **Connect storage** is where you connect a bucket for Enterprise Frontier Safeguards (beta) customer-owned storage. It's on the Data retention page of the Claude Console, with **Organization** selected at the top. Being able to select **Google Cloud Storage** there is a prerequisite for the setup. If you can't select it, talk to the account team before you start the first part, which is checking your Google Cloud organization policies. Creating and testing the bucket and using it in a workspace come after that.